**`./workshop breakout`**

`./workshop breakout` is the Agent SDK Workshop command for breakouts, the use-case exercises in which a participant assembles an agent with the Claude Agent SDK for Python from pre-built tools and sub-agents. With no argument, it lists the available breakouts. Followed by a name, it runs that specific breakout.

```bash
./workshop breakout          # list
./workshop breakout <name>   # run one
```

On Windows, the command is prefixed with `python`: `python workshop breakout`.